# Decision Guide: Choosing Axes for a Positioning Map

A Positioning Map, as the competitive-brief skill in Anthropic's marketing plugin (knowledge-work-plugins repository) defines it, plots competitors on a 2x2 matrix. The two axes are meant to be the two most important dimensions for your market, and the aim is to identify which quadrant is underserved or where your differentiation is strongest.

The skill lists five common axis pairs. Match them to what matters in your market:

- **If cost and feature depth matter**, consider Price vs. Capability (low cost / basic vs. premium / full-featured).
- **If simplicity trades against flexibility**, consider Ease of Use vs. Power (simple / limited vs. complex / flexible).
- **If customer size and sales motion divide the field**, consider SMB Focus vs. Enterprise Focus (self-serve / individual vs. sales-led / team).
- **If product scope is the question**, consider Point Solution vs. Platform (does one thing well vs. does many things).
- **If novelty competes with history**, consider Innovative vs. Established (new approach vs. proven track record).

Alongside the map, the skill's positioning strategy includes a one-sentence statement, defined or reverse-engineered for your company and for each competitor: "For [target audience], [product/company] is the [category] that [key benefit/differentiator] because [reason to believe]." The skill illustrates it with Acme, described for mid-market SaaS marketing teams as "the campaign management platform that unifies planning and execution in one workspace."

Two parts of the finished brief deal with related findings. Opportunities holds positioning gaps you can exploit, unclaimed messaging angles, audience segments competitors are underserving, and content or channel opportunities. Threats holds areas where competitors are strong and you are vulnerable, trends favoring their positioning, and recent moves that could shift the market.